"An equalizer for small businesses" is how one leader of a 40-person firm described Claude, saying it let her company do work on the scale of a 100- or 200-person firm. She was Cara Roellgen of KBSO Consulting in Carmel, Indiana. A drop from 120 hours of work to five minutes was reported by Pedro Rubio, who founded and leads Blackfyre GovCon in Washington, D.C. Both gave these accounts on the first leg of Anthropic's Claude SMB Tour.